**Claude Console: the place to create API keys**

The Claude Console (https://platform.claude.com/) is where new API keys for Claude Platform are created. The Admin API, which lets you manage members, workspaces, invites and API keys programmatically, can't create a key. Its reach covers only keys that already exist, so any new key starts in the Claude Console, and the Admin API can work with it from then on.